**Organization settings > Usage** on claude.ai, at claude.ai/admin-settings/usage, is where Claude for Teams and Enterprise organizations set spend limits. On these plans, Claude Code spend is managed through claude.ai. The Claude Help Center explains how the limits work in two separate articles: one for Team and seat-based Enterprise plans, and another for usage-based Enterprise plans.